Before starting deep debugging on an iOS app that embeds the Zoom Meeting SDK, a developer can run through a short preflight checklist. The partner-built Zoom plugin for Claude, in the repository anthropics/knowledge-work-plugins on GitHub, provides one at `partner-built/zoom-plugin/skills/meeting-sdk/ios/RUNBOOK.md`, titled "Meeting SDK iOS 5-Minute Preflight Runbook". The skill does not require this file and is entered through `SKILL.md` instead; the runbook is a recommended operational convention.